# Regex patterns in the Claude API's tool search tool

Tool search is the Claude API feature through which Claude locates tools in a catalog and loads them on demand. It is available on Claude 4.5 and later models. In its regex variant, `tool_search_tool_regex_20251119`, the search is a regular expression in the form that Python's `re.search()` accepts. A supported model such as `claude-opus-5-6` writes these patterns in place of natural language queries. A pattern can be no longer than 200 characters, and matching is case-insensitive.

Four kinds of text are searched: a tool's name, its description, the names of its arguments, and the descriptions of those arguments. The other variant, BM25, covers the same four. Wording inside an input schema's arguments is therefore searchable along with the tool's top-level text.

The simplest common pattern is a bare word. `"weather"` matches tool names and descriptions that contain "weather". A wildcard widens the match to a naming family: `"get_.*_data"` covers both `get_weather_data` and `get_user_data`. Alternation handles uncertainty about sequence, so `"database.*query|query.*database"` succeeds whichever of the two words comes first.

You can see the pattern Claude chose in the response. It appears in the `input` of the `server_tool_use` block, which records the search call:

```json
{
  "type": "server_tool_use",
  "id": "srvtoolu_01ABC123",
  "name": "tool_search_tool_regex",
  "input": { "pattern": "weather", "limit": 10 }
}
```

The regex variant uses the key `pattern`, while BM25 uses `query`. The `limit` key is optional and sets a ceiling on how many matching tools come back. Without it, the search returns up to 5 tools. With it, the ceiling may be any integer between 1 and 10,000.